Converting Los Angeles time to UTC in his head, a surf-report developer keeps getting the hour wrong for an agent that should summarize conditions at 7 each morning. His co-founder, meanwhile, wants a buoy check every 20 seconds.

A scheduled deployment in Claude Managed Agents (beta, header `managed-agents-2026-04-01`) removes the conversion. Its `schedule` takes a cron `expression` and an IANA `timezone`, in the form `{"type": "cron", "expression": "0 20 * * 5", "timezone": "America/New_York"}`. For the morning summary:

```json
"schedule": {
  "type": "cron",
  "expression": "0 7 * * *",
  "timezone": "America/Los_Angeles"
}
```

The expression is standard POSIX cron, ordered `minute hour day-of-month month day-of-week`, and it matches local wall-clock time.

The 20-second check cannot be expressed this way. Minute-level granularity is the maximum, so no schedule can be finer than one minute.